Priya builds reporting tools for a regional insurer. Her Claude agent answers questions by pulling records from an API that returns 20 rows at a time, and analysts complain about the wait. She wants measured evidence before she restructures anything.

Programmatic tool calling on the Claude API is the option to test. The model writes one script that makes the tool calls from a code execution container, then reads only what the script prints. The Claude Cookbook "Latency Optimization on the Claude API" (November 2, 2026) ran a similar job: Opus 5.5 at medium effort summed Texas payouts on 2022 losses from a tool serving 20 rows per page. Direct tool calls took 46.8 seconds and 5,262 output tokens. The scripted version took 36.0 seconds and 816 output tokens. Both answers were correct. Latency changes with service conditions, so Priya's own timings may differ.